**What happens to a follow-up request that carries earlier reasoning**

A support bot on Claude Opus 5.5 answers a question, and the next request includes that answer along with its thinking blocks. Before using those blocks, the platform verifies that `system`, `tools`, and the earlier messages are unchanged since Claude wrote each block, and that no thinking block lying between others was dropped or relocated. If any of those conditions is broken, the request fails the verification. Claude Platform calls it the prefix check, and every request returning thinking blocks to a model with preserved thinking goes through it.